**Q: My Claude Code mod draws some context above the question dialog. It shows up in the Desktop app, but in the terminal the dialog appears with none of it. Bug?**

More likely you are over the row limit, which is lower in the terminal. Elements above the question dialog are limited to 12 rows in the terminal and 48 rows in the Desktop app or the VS Code extension. Over the limit, the dialog appears without your elements, which matches what you see.

Two details affect the count. Rows are counted at a 40-column width, whatever room you seem to have on screen. The limit also covers all mods' elements together, so other mods drawing in that spot use the same allowance.